**Q: Our Sentry org rejects user-bound OAuth tokens. Does that rule out the scheduled Sentry triage quickstart for Claude Managed Agents, and does it break the Sentry plugin in Claude Code as well?**

The MCP-based quickstart in `managed-agents/sentry` of anthropics/claude-quickstarts cannot serve such organizations for now. Sentry's hosted MCP server takes organization-issued tokens only under the `Sentry-Bearer` scheme, and the Managed Agents vault cannot send anything but `Bearer`. The quickstart's README says the limit lasts until the platform adds an authorization-scheme option to the `static_bearer` credential type.

On the second point, the README says the interactive plugin path is unaffected. Its reason is that Claude Code holds that OAuth session itself.